Comparing one period with another, flagging months when business was slow, and summarizing the overall cash position are all things a FreshBooks user can ask Claude to do. The Claude marketplace listing groups them under "Track Revenue and Cash Position" and says they come with a real-time view of money flowing in and out. The integration offering them is the FreshBooks connector.